Platform support for Anthropic SDK middleware, the hook that runs developer code before a request is sent and after a response is received, covers seven platforms. Its status is stable on each of them:

- Claude API
- Amazon Bedrock
- Amazon Bedrock (bedrock-runtime)
- Claude Platform on AWS
- Claude Models on Google Cloud (Anthropic managed)
- Claude Models on Google Cloud (Google managed)
- Microsoft Foundry